# Troubleshooting Claude Science (beta) in Cowork-only organizations

These entries apply to Team and Enterprise organizations that run Claude Science, Claude's scientific research tools, in Cowork because **Chat and Cowork unified** is off.

**A member can't get Claude Science working in a task.** Confirm that the task is on the member's computer, in the Claude desktop app at version 19.28495.1 or later. Check that **Claude Science** was added from **Plugins** or **Customize** in the sidebar, or installed by an Owner. An Owner should verify that **Set up** was completed in **Organization settings > Claude Science** (choosing **In Cowork only** and **Continue** if asked) and that **Members' computers** is on. Custom roles also need **Local code execution**.

**Those checks pass.** Look at the prerequisites. Cowork has to be on. Where they appear, **Local tasks** (**Organization settings > Capabilities**) and **Allow local MCP servers** (**Organization settings > Connectors**) must be on too. A device policy can override **Allow local MCP servers**, and enabling it also permits members to run local servers they add themselves.

**The member wants the Reviewer, which has Claude check its work.** It needs a newer app: version 19.56994.0 or later. Start a new Cowork task, let Claude use Claude Science, then select **Review** in the task's side panel.

**Auto-review never starts.** This is expected, because auto-review doesn't run in Cowork. Interactive viewers do work there.

**The organization has since moved to Chat and Cowork unified.** Claude Science now lives in chats. Earlier tasks still open, and a member continues one by adding its files to a new chat.